**Q: Our `chat` and `cowork` cost rows shrank, and something called `chat_cowork_unified` showed up. I thought chat usage always landed under `chat`?**

That stops being true for members who have Chat and Cowork unified turned on. Chat and Cowork unified brings Cowork's features inside claude.ai chat. In the beta Get Cost By Dimension report (`GET /v1/organizations/analytics/cost`) grouped by product, such a member's chat usage and Cowork usage are both reported under `chat_cowork_unified` in place of `chat` or `cowork`.

To follow overall chat and Cowork spend, read all three values together. If you filter by product, `chat_cowork_unified` is accepted as a filter value only where Chat and Cowork unified is available, so a query written for one organization may not carry over to another.